**I run a couple of shops on Pine Labs. If I connect Pine Labs One to Claude, I can ask it to refund a customer straight from the chat, right?**

No. The Pine Labs One connector for Claude does not initiate payments, refunds, payouts or transfers of funds. Where money is concerned, what it offers is visibility. You can view recent transactions, transaction summaries, settlements and payouts, along with your merchant profile, your stores, your POS (point-of-sale) terminals and the status of service tickets. So Claude can help you look up a recent sale or check a payout, but the refund itself cannot be started through this connector.